**Q: Set `CLAUDE_CODE_EVEN_MORE_DANGEROUSLY_SKIP_PERMISSIONS`, got "has no effect in this session". Will it kick in later if I wait?**

It won't. When Claude Code prints `has no effect in this session` or `has no effect on dangerous rm commands in this session` at startup, removals that target critical paths keep their usual prompt or denial for the entire session.

The variable (Claude Code v2.1.311 or later) is meant to let those `rm` and `rmdir` commands run unprompted in `bypassPermissions` mode, so something is blocking it. Possible causes include a `PermissionRequest` hook, a deny or ask rule covering Bash, Edit or Read, or a `claude` launched inside another session. Fix your cause and start `claude` again, and only in an isolated environment whose contents you can afford to lose.